# How to prepare a service key for a Managed Agents workload

These steps apply to environment variable credentials in Claude Managed Agents (beta). Such a credential is a secret stored in a vault and injected into the sandbox's outgoing HTTPS requests. Self-hosted sandboxes do not support it.

1. **Reduce the key at its issuer.** An agent can do anything the key allows, so grant only the permissions the agent needs. For a mounted GitHub repository, use a fine-grained token with minimum permissions. Sandbox code can fetch from and push to that repository with the token for the whole session, so add write access only if the agent must push.

2. **Find out where the service reads the key.** If it expects the key in the request body, header-only injection sends it the placeholder, and it rejects the request.

3. **Set `injection_location`.** For a service that reads a header, use this value:

```json
{"header": true, "body": false}
```

Request bodies are often assembled from content the agent reads, which leaves a key in a body more exposed. Send both fields. Omitting the object on create turns on header and body injection together, and an update leaves unsent fields as they were, so an update containing only `header` does not turn `body` off. Even with headers only, code can use the key on each host the credential allows.

4. **Choose the workspace.** Whoever can start sessions in a workspace can reference its vaults, so workloads with different trust levels need separate workspaces. Confine each workload to one, preferably through a Workload Identity Federation rule enabled only there, or else through an API key scoped to it. Federation gives your application short-lived Claude API access tokens, leaving no long-lived Claude API key to leak.